**Q: I assumed every MCP server that needs credentials has to run the OAuth flow, so I've started wiring it into my stdio server. Am I on the right track?**

You should change course. The Model Context Protocol (MCP) authorization specification, version 2026-07-28, defines its OAuth-based flow for HTTP-based transports. For implementations that use the STDIO transport, it says they SHOULD NOT follow that specification. A STDIO implementation that supports authorization should retrieve its credentials from the environment instead. So drop the OAuth 2.1 flow from the stdio server and have it read the credentials it needs from its environment. The OAuth flow becomes relevant if you later offer the server over an HTTP-based transport and want authorization there.